**When the server doesn't confirm a Claude Code sign-out**

Signing out of Claude Code involves revoking the login, and the server may not confirm that this happened. Since Claude Code 2.1.326, the terminal handles the situation by retrying the revocation and, when confirmation still doesn't come, by saying where to revoke the login. The behavior applies to both the `claude auth logout` command and the `/logout` command.